**What a Claude Code heap snapshot contains**

Message text stopped appearing in Claude Code heap snapshots by default as of release 2.1.359 (January 5, 2027). That does not make a snapshot free of your data: it retains sizes plus class, function and property names, which may originate from that data. The default snapshot comes from running `/heapdump`, while `/heapdump --with-text` produces one that includes the text.